Auto-connect with Enterprise Managed Auth is unavailable for an MCP server that Claude reaches through an MCP tunnel in Claude Enterprise, since it doesn't work through a tunnel. The consequence falls on users: OAuth sign-in to the MCP server is carried out by each member, one by one. A rollout of a tunneled OAuth server should therefore include that individual sign-in step for everyone who will use it.